**Decision guide: how the math-olympiad skill routes a competition problem**

The math-olympiad skill in Anthropic's claude-plugins-official repository gives Claude different instructions depending on the kind of problem and on how the attempt turns out.

**Is the problem being read as intended?** The skill puts a specification-gaming check first, which means explicitly asking "is this the intended interpretation?" before solving. It names solving the wrong reading as the #1 failure mode in prior work, and reports that 50 of 63 "correct" answers there had solved the wrong reading of the problem.

**Is the answer a number, as on the AIME?** In that case the proof machinery is skipped. Claude runs 5-7 solvers with varied approaches and takes a majority vote on the numeric answer. When the solvers produce no majority, Claude verifies the top 2 candidates by substitution.

**Is it an olympiad proof (IMO, Putnam, USAMO)?** The full workflow applies, including adversarial verification of the proof.

**Did the proof pass verification?** It then goes to a presentation agent. The skill handles correctness and elegance as two separate steps, so this agent is given a proof that is already verified, and its job is to find the cleanest way to say it.

**Could the problem not be solved?** Claude reports "no confident solution" along with its partial results. The skill calls this calibrated abstention. It follows from the measure that the skill optimizes, which is conditional accuracy (whether an answer marked "solved" is right) and not coverage.